A backend developer's integration tests need a real database and a cache. He has been mocking both because he assumed a remote coding session would have neither.

Claude Code cloud sessions, which run on a remote VM, come with PostgreSQL 16 and Redis 7.0 pre-installed. Neither runs by default, so he asks Claude to start them, and Claude runs:

```bash
service postgresql start
service redis-server start
```

If his services are containerized, Docker is there too: docker, dockerd, and docker compose are all included. For shell work, the VM carries the utilities git, gh, jq, yq, ripgrep, tmux, vim, and nano.

Cloud sessions are available on Pro, Max, Ultra, and Team plans, and for Enterprise users whose seat includes Claude Code.